The Porkbun MCP server has two kinds of tools that work with no credentials: its documentation-search tools and its mock tools. An assistant can use them without a Porkbun key. The server is Porkbun's official one, exposes the Porkbun v3 API as native tools for AI agents, and is listed as a plugin in the Claude marketplace.